A home-renovation chat assistant stores its conversations in a database. In one turn, Claude fetched a paint supplier's page and called the app's room-measurement function at once, and the answer took two responses. The developer is tempted to store only the final one.

The Claude API expects the complete exchange on later requests. After a turn that mixes a server tool (run by the API) with a client tool (run by your code), `messages` should hold these entries in order:

1. The first response, as an `assistant` message.
2. The user message with the `tool_result` blocks.
3. The next response, as another `assistant` message.

The first response is the only place where the `server_tool_use` call appears, and its result sits in the later response. History accumulates here exactly as it does for any other tool-use exchange.